The onboarding guide at a furniture maker tells new developers to log in to the command-line tool before running the assembly-instruction rewriter. The company has since started reaching Claude through its Google Cloud project, and the person updating the guide wonders whether the login step survives.

It changes. For Claude Models on Google Cloud (Anthropic managed), `ant auth login` doesn't apply. The `ant` CLI (1.43.0 or later) is signed in with Google's command for Application Default Credentials, after the project and workspace ID are set:

```bash
export ANTHROPIC_GOOGLE_CLOUD_PROJECT=assembly-docs
export ANTHROPIC_GOOGLE_CLOUD_WORKSPACE_ID=wrkspc_...
gcloud auth application-default login
ant auth status
```

The last line is the check: it should report `Google Cloud` as the active credential. The guide can add that the identity making calls needs `roles/claude.user` on the project.